Whether to open a new matter for a letter from a known counterparty depends on the status of the matter already on file. With a closed one, the counterparty has returned, and it falls to the user to choose between a new dispute, which gets a new matter, and a resurrected dispute, which means reopening or amending. With an active one, the letter is almost certainly the same matter and should be added to it, with `related_matters` updated for a tangent. These are the direct-match rules in `/demand-received`, from Anthropic's claude-for-legal litigation-legal plugin.